Last time the developer of a seed company's internal crop-trial summarizer booked a setup session, it ended in ten minutes over a missing permission. For the safeguards rollout, he wants a go/no-go list to confirm the day before.

Setting up Enterprise Frontier Safeguards (EFS), in beta on Claude Platform on AWS, has three prerequisites:

1. The Admin role in the Claude Console. He gets it by opening the **Claude Platform on AWS** service page in the AWS Console, selecting **Admin**, and clicking **Sign in**.
2. Access to EFS for the organization. Having access doesn't turn EFS on for any workspace.
3. IAM permissions for the IAM principal he uses.

With all three confirmed, he can move on to the new workspace and the bucket.